**Q: I build our internal spend dashboard in Go. Can the usage and cost reports be narrowed to Claude Meetings or Claude Science, and is there anything new for per-user numbers?**

Both products are available in the product filter of the usage and cost reports. The Anthropic Go SDK added Claude Meetings to that filter in version 2.22.0 (2026-12-14) and Claude Science in version 2.25.0 (2026-12-18). Version 2.22.0 also added chat and session tags to the usage and cost reports.

For user-level data, look to 2.25.0. It added connector file upload and download counts to user analytics, and it added each user's tagged request count to the analytics users report. A dashboard that wants all of these needs 2.25.0 or later.